`$.tool.register` is the call with which a mod (a Claude Code plugin's code) registers a tool. Claude Code 2.1.333 added traits for such tools: read-only, concurrency-safe, destructive, runs code, a search hint, a when-to-use line and a display title. It also added two fields to a mod's `tool.run` answer: `content` gives Claude text and image blocks for a tool call, and `isEnd` ends the turn after it.

```
$.tool.register
tool.run
content
isEnd
```